**I figured a tool's schema is treated just like the rest of my prompt. So is protected health information handled the same way in a strict tool's schema?**

It isn't. When a tool in Claude's Messages API has `strict: true`, the API compiles its JSON Schema into a grammar that limits which tokens Claude can pick. As of October 2026, those compiled schemas don't get the same protections for protected health information (PHI) as prompts and responses do.

For that reason, keep PHI out of four places in the schema of a strict tool: property names, `enum` values, `const` values and `pattern` expressions.